**Can a bare `*` share a Claude Tag hosts list with other hosts?**

*Hello! I wanted a block entry on `*`, or maybe `["*", "example.com"]` in an allow entry. Are either of those OK?*

Neither is permitted. In the Claude Tag API (beta, Claude Enterprise organizations only), `*` matches every host, and it's usable only in an allow entry that has no other host.

The `hosts` list accepts two other forms. `example.com` matches that one host. `*.example.com` matches every host beneath `example.com` at any depth, such as `a.b.example.com`, while leaving out `example.com` itself. To cover both, list both:

```json
{"hosts": ["example.com", "*.example.com"]}
```

Whichever form you pick, a host can't include a scheme, port, or path. Ports belong in `ports` and paths in `path_patterns`.